**Enabling a federation rule across a whole organization**

One boolean turns an Anthropic federation rule on for all workspaces in the organization, both existing ones and any that are created later. Once it is true, token exchange disregards the read-only `workspace_ids` list, even if that list still has entries. An empty `workspace_ids` list is possible in another case: an older rule with only the legacy `workspace_id` binding. The boolean is `applies_to_all_workspaces` on `anthropic_federation_rule`, a resource in the Anthropic Terraform provider (public beta).

```terraform
applies_to_all_workspaces = true
```